# How to Prepare a Campaign with the Supersei CRM Connector

Marketing users of the Supersei sales CRM can prepare WhatsApp and email campaigns from a conversation with Claude through Supersei CRM, a connector in the Claude marketplace. Any Supersei plan is enough, and a trial counts.

**Step 1: Preview the audience.** Ask Claude to preview the audience for the campaign before anything is written or sent.

**Step 2: Prepare a draft.** Request the campaign on the channel you want, WhatsApp or email. It is prepared as a draft. The connector's tool list includes `create_email_campaign` and `cancel_campaign`.

**Step 3: Confirm the count.** A campaign launches only after you confirm the exact count. This matches the general rule in the connector's listing, which says that bulk actions are set up as drafts and need a confirmed count. Other tools with bulk in their names are `bulk_enroll_in_sequence` and `bulk_delete_leads`.

**Step 4: Follow up one lead at a time.** For individual work the listing describes a different check. A single send displays its exact text beforehand, and a booking displays its exact slot. Tools for leads and tasks include `create_lead`, `assign_lead`, `change_lead_stage`, `add_lead_flags`, `add_note`, `complete_task`, `cancel_task` and `cancel_meeting`. The list also has `create_company` and `create_custom_field`.

**Step 5: Disconnect if you need to.** You can end the connection whenever you choose, either from Claude or from Settings > API keys.